**Has Anthropic published anything about using Claude to handle its own build and test incidents? Who wrote it?**

Yes. The article is titled "Claude on call: How Claude Tag serves as Anthropic's first responder for CI/CD failures" and is dated August 18, 2026. Its author is Sachin Malhotra, an engineer on Anthropic's Continuous Integration (CI) team. In it he walks through the on-call agent he built, which powers CI incident response at Anthropic. The agent's backbone is Claude Tag, the product through which Claude is added to the team's on-call Slack channel. Malhotra describes the setup and how the agent works at each step of an incident so that other teams can build a similar agent themselves.